# Briefing: The Research Step of the Clinical Trial Protocol Skill

**Subject.** Step 1 of the clinical-trial-protocol-skill, in the anthropics/life-sciences repository, researches similar trials, FDA guidance and published protocols for a device or drug intervention.

**When its instructions load.** The skill's steps are defined in subskills, which are separate markdown instruction files. Claude is directed to open a subskill only when its step is ready to execute, never earlier, and then to follow every instruction that the file contains. The Step 1 file is consequently left unread while Step 0 collects intervention information, and the same rule holds for every other step.

**Hard dependency.** Protocol research requires an MCP server. Step 1 is where the skill detects that the server is unavailable. It responds by showing an error with installation instructions and allowing a retry after the user installs the server. No fallback exists.

**What survives the analysis.** Step 1, like every step, summarizes aggressively under the skill's data minimization strategy.

Retained:
- the top results, 5-10 at most
- key facts and IDs, for example NCT numbers and endpoint types
- a rationale of 2-3 sentences

Discarded:
- raw MCP query results, which have no further use once analyzed
- full FDA guidance text, apart from excerpts and citations
- lower-ranked search results

**Output format.** Results are saved as waypoints, the files in the `waypoints/` directory that hold each step's work. Steps 0 and 1 are the two steps listed as writing JSON waypoints. These hold structured data intended for programmatic access, measure 1-15KB, and are easy to parse and reference.

**Implication for reviewers.** Someone who opens the Step 1 output should expect a short list of top results and cited excerpts, not the complete search output or entire guidance documents.